**An error path with a screenshot and a leftover flag**

Sofia's website-audit agent crawls client sites for broken links. When a crawl dies, her handler returns a screenshot of the last page, marks the result with `"status": "failed"`, and still includes the `"is_error": false` default from older code.

Two Claude API rules for `tool_result` blocks conflict with that handler. First, a block may carry `status` or `is_error` but never both, and the values make no difference: even `false` beside a `status` isn't allowed. Second, the `content` of a `failed` result has to be text and can't be empty, the same requirement that applies with `is_error: true`. The screenshot has to give way to a written message:

```json
{
  "type": "tool_result",
  "tool_use_id": "toolu_01",
  "content": "The crawl stopped at page 41: the server closed the connection.",
  "status": "failed"
}
```

Because `failed` means that the call ended with an error, exactly as `is_error: true` does, Sofia loses nothing by deleting the old flag.